**Wouldn't a note like "friendly and professional" be enough of a voice description for the Small Business plugin?**

It wouldn't. The `voice-profile.md` file in Anthropic's Small Business plugin singles out that exact description as useless, on the grounds that it "describes every business email ever written." A voice profile, the plugin's record of how an owner writes, has to be specific enough to imitate. The file's worked example for a sample owner named Ray shows the level of detail: the sign-off is "Thanks, Ray" and never "Best," sentences average 11 words, and the ask lands in line 2 or 3. The stated bar is that anyone reading the profile could write as the owner.